**What exactly was shut off on August 17, 2026? I'm auditing old dependencies.**

Two things shared that end date, both announced on July 17, 2026. The first was the legacy Workbench in the Claude Console, at platform.claude.com/workbench, whose access was set to end that day. The second was the group of experimental prompt tools APIs for generating, improving, and templatizing prompts:

```
/v1/experimental/generate_prompt
/v1/experimental/improve_prompt
/v1/experimental/templatize_prompt
```

After removal, requests to those three endpoints return an error. For your audit, search repositories and scheduled jobs for each of the three paths, and look for bookmarks or internal guides that link to the legacy Workbench address.